A Managed Agents agent on Amazon Bedrock can come across URLs in user messages, in custom tools' results and in the results of the `web_search` and `web_fetch` tools. The Anthropic Terraform provider, which is in public beta, lets a configuration decide for each of these origins whether `web_fetch` may fetch its URLs. The three optional attributes are `user_input`, `client_tool_results` and `server_tool_results`, in that order of origin. All three sit inside `tools.agent_toolset_20260401.configs.web_fetch.url_sources` on the `anthropic_beta_bedrock_agent` resource.

```terraform
url_sources = {
  user_input          = { none = {} }
  client_tool_results = { none = {} }
  server_tool_results = { all = {} }
}
```